A platform engineer wrote a hook callback in the Claude Agent SDK for Python that vetoes shell commands touching the build directory. One afternoon the callback threw an exception from a typo, and the command went through as though the hook had never spoken. He wants a broken guard to stop the action.

Version 0.2.177 of the SDK added the `on_failure` option to `HookMatcher` to control what happens when a hook callback fails. The default, `"continue"`, treats a failure as no decision. Setting `on_failure="block"` on the matcher blocks the action in three cases: the callback raises, it returns `None`, or it returns a value the CLI rejects.

The option needs a CLI version that supports it. Connecting to an older CLI with `on_failure="block"` raises `CLIConnectionError`, so he should update the CLI alongside the SDK before switching his guard over.